# Worked Example: Two Reasons a Zoom WebSocket Closes

A developer is building a Node.js service that logs Zoom meeting events over a WebSocket, a persistent connection tied to an event subscription in a Zoom Marketplace app. She works with the `setup-zoom-websockets` skill from the partner-built Zoom plugin for Claude (anthropics/knowledge-work-plugins repository). As a starting point, she reads `just-zoomit/zoom-websockets` on GitHub, which the skill names as a Node.js WebSocket sample using Server-to-Server (S2S) OAuth.

**First disconnect: an idle socket.** Her service connects, no events arrive for a while, and the connection drops. The skill describes this behavior: Zoom closes idle connections, so periodic heartbeats are required. She adds a recurring ping.

**Second disconnect: a second copy of the service.** Later she starts the service on her laptop while the server copy is still running, and both use the same subscription. The server's socket closes. The skill's warning covers this case: "Only ONE WebSocket connection can be open per subscription at a time." Opening a new connection closes the one that already exists. She stops the laptop copy so that a single process holds the connection.

**Recovering automatically.** To avoid manual restarts after a drop, she follows the skill's recommendation to reconnect automatically. Its sample calls `connectWebSocket()`, the function that gets an access token and opens the socket, and it retries 5 seconds after a `close` event:

```javascript
function connectWithReconnect() {
  const ws = connectWebSocket();
  
  ws.on('close', () => {
    console.log('Connection lost. Reconnecting in 5 seconds...');
    setTimeout(connectWithReconnect, 5000);
  });
  
  return ws;
}
```